An export that covers several linked organizations through the Compliance API can carry on when one organization's customer-managed encryption key stops working. Session metadata stays available everywhere, and the other organizations' transcripts are not touched. For the affected organization, the export should halt its transcript walk, and someone should look up the key's status in the key management service. The trigger for this handling is a 503 reading "Captured content is temporarily unavailable. Try again shortly." that keeps coming back from the local session messages endpoint.